`could not connect` and `the reply came from a network proxy, not Anthropic` are two causes Claude Code can give when it can't load organization settings that are required before a session starts. For either one, check the network connection. On a corporate network, ask IT to allow HTTPS to `api.anthropic.com/api/claude_code/policy_limits` and `api.anthropic.com/api/claude_code/settings`. Then select **Retry now**, or run the command again.